**I'm new to this. Why does Anthropic make such a point of "multiplayer" AI, and where does agent identity fit?**

Anthropic uses "single player" for one person chatting with one assistant, and "multiplayer" for products like Claude Tag, where Claude sits in a shared channel alongside many people. According to its article on agent identity in Claude Tag, the shift from single player to multiplayer AI makes long-running, team-based work possible. Agent identity is the access model in which Claude holds its own admin-provisioned accounts tied to the workspace. Anthropic's claim is that this model ensures Claude's access to tools is "broad enough to be useful, but scoped enough to be secure at enterprise scale."